Checking several things at once, such as a file's path and the text being added, calls for a `conditions` list in place of a lone `pattern`. Each entry names a `field`, an `operator` and a `pattern`:

```markdown
---
name: my-rule
enabled: true
event: file
conditions:
  - field: file_path
    operator: regex_match
    pattern: \.ts$
  - field: new_text
    operator: contains
    pattern: any
---

Warning message
```

The simplest alternative needs only `name`, `enabled: true`, an `event` such as `bash`, and `pattern`, with the message below the frontmatter. Both shapes are hookify rule templates from the writing-hookify-rules skill of the hookify plugin (anthropics/claude-plugins-official).